Token-based administration of a Claude Platform organization starts by clearing one environment variable:

```bash
unset ANTHROPIC_API_KEY
```

This step matters because Anthropic's SDK and the `ant` CLI send the API key, not the access token, for as long as that variable is set. Once it is cleared, the default SDK client, which in Python is `anthropic.Anthropic()`, authenticates to the Admin API with the token in `ANTHROPIC_AUTH_TOKEN`. To authenticate with an Admin API key instead, put the key in `ANTHROPIC_API_KEY`.